**I'm building a little Zoom tool that creates a poll for a meeting, lets me look at it, edit it and throw it away. I'm new to OAuth scopes. What should I be asking for?**

You need one scope per action, and all four end in `poll`. The partner-built Zoom plugin in anthropics/knowledge-work-plugins keeps a granular scopes reference, `granular-scopes.md`, that pairs each Zoom API endpoint with its permission strings. For a single meeting poll it gives:

- Create a meeting poll: `meeting:write:poll`
- Get a meeting poll: `meeting:read:poll`
- Update a meeting poll: `meeting:update:poll`
- Delete a meeting poll: `meeting:delete:poll`

Every one of the four is listed three ways: without a suffix, with `:admin`, and with `:master`. Deletion, for instance, appears as `meeting:delete:poll`, `meeting:delete:poll:admin` and `meeting:delete:poll:master`.